Imagine that the live text for a Claude Managed Agents (beta) reply covers only the opening lines, and the finished message then arrives several sentences longer. That outcome is allowed, since the `event_delta` fragments that make up a preview might be shed under load. The right response is to drop the accumulated text and show the content of the buffered `agent.message` in its place. What event deltas guarantee is a prefix: fragments joined in arrival order per `(event_id, index)` always match the start of the buffered event's `content[index].text`.